**Why the export folder is a secret**

Sign-in credentials and connector tokens end up in the output folder alongside conversation text when a user's add-in data is exported. Anyone handling such a folder should therefore treat it as a secret, which is the instruction Anthropic gives in the README of the `claude-for-msft-365-install` plugin. The warning applies to exports of data from the Claude Office add-in.